A Claude account token is the credential that Claude for M365, Anthropic's Office add-ins, holds when a user signs in with a Claude account. Like other sign-in credentials, it goes to the services the sign-in is for. It also goes to `claude.ai` with feature-flag requests, which ask which features the add-in should show. While the user dictates, the token goes to Anthropic's server at `pivot.claude.ai` as well, and that server uses it to open the connection to Anthropic's transcription service.